A wedding-seating planner built on Claude has an eval that scores its table assignments. The developer wants it improved over the afternoon while she meets a florist, but she doubts she can leave an automated process alone with her code.

Eval hill-climbing, started with `/claude-api hillclimb`, is a loop that runs the eval, reads the failures, changes the codebase and runs again. It edits no file until she has given the plan a clear yes. The plan comes by default, without her asking, and has three pieces: a scope table of what will and won't change, a decision on who applies each change, and a short paragraph on how the loop will run. Having approved those in advance, she can trust the loop to proceed without checking on it every twenty minutes.